**Turning my Python chat history into a summary**

*I keep a `history` list in a Python script that uses the Anthropic SDK. How do I hand it over for summarizing?*

Use on-demand compaction, a beta Claude API feature reached through the SDK's beta namespace, `client.beta.messages.create`:

```python
import anthropic

client = anthropic.Anthropic()

history = [
    {"role": "user", "content": "Help me outline a podcast episode."},
    {"role": "assistant", "content": "Open with a hook, then cover three segments."},
]

response = client.beta.messages.create(
    model="claude-opus-5-6",
    max_tokens=16000,
    betas=["compact-2026-09-04"],
    messages=history,
    compaction={"type": "summarize"},
)
print(f"Stop reason: {response.stop_reason}")
```

A completed call prints `compaction` as the stop reason. The `max_tokens` value limits the whole call, thinking included, so it needs room for a long summary; a call that hits the limit returns none. Claude Opus 5.6 writes long summaries and needs at least 16,000.